**`HOST` and `LOCATION` in the `setPublisherModelConfig` URL**

`HOST` and `LOCATION` identify the endpoint that a `setPublisherModelConfig` call applies to, for example `aiplatform.us.rep.googleapis.com` and `us`. The call turns off Google's data retention and data sharing for Enterprise Frontier Safeguards (EFS, beta) on Google Cloud, but only for the one Claude model in the URL. Run it for each project, model, and endpoint where either setting is on. Cyber Verification Program users should consult their account team beforehand.

```text
https://aiplatform.us.rep.googleapis.com/v1beta1/projects/PROJECT_ID/locations/us/publishers/anthropic/models/MODEL:setPublisherModelConfig
```